**Is the old gateway login configuration about to break?**

A systems administrator at a university set up interactive gateway sign-in for Claude Desktop some time ago. A colleague tells him the keys he used are now deprecated, and he considers cancelling his weekend to rewrite the configuration.

There is no deadline. Claude Desktop v2.7032.0 (2026-09-22) deprecated the gateway-only spellings for third-party (3P) deployments with no end date, and they keep working. The same release added spellings shared by the gateway and Bedrock providers for signing in through an OpenID Connect identity provider.

| Deprecated, gateway only | Added in v2.7032.0 |
|---|---|
| `inferenceCredentialKind: "interactive"` | `inferenceCredentialKind: "external-idp"` |
| `inferenceGatewayOidc` | `inferenceIdpOidc` |
| `inferenceGatewayOidcAuthFlow` | `inferenceIdpAuthFlow` |

He can leave his gateway configuration in place for now and move to the shared keys when it suits him.